Do Claude Sonnet 5.6 and Claude Sonnet 5 draw on the same Claude API limits? They do not. Sonnet 5.6 shares with Sonnet 5.5, whereas Sonnet 5 stands alone, as do Sonnet 4.6, Opus 5, Fable 5.2, Haiku 5.5, and Haiku 4.5. Opus 5.6 shares with Opus 5.5, and Fable 5.1 shares with Fable 5. Sharing extends to RPM, ITPM, and OTPM (requests, input tokens, and output tokens per minute), plus limit increases and workspace rate limits. The largest shared group holds Opus 4.8, 4.7, 4.6, and 4.5, which is deprecated on the Claude API, under the name Claude Opus 4.x.